**The user profile ID on a billed request**

A user profile ID, such as `uprof_01HV9Z`, identifies the developer's record for one customer. In Linked billing, a beta Claude API feature, a request that bills the customer carries this ID, and the ID tells Anthropic whom to bill. The request itself is sent by the developer's back end, authenticated as the developer's own operator service account. This works after the customer has approved the developer's OAuth app, which connects the profile to the customer's Claude organization.